**We share one scope list between product login and connector sign-up with Claude, and it contains `offline_access`. Harmless?**

It can cost you a token. A new sign-in with `offline_access` in `scope` can end the refresh token that your product already holds for that person. So if someone signed in with Claude on your product earlier and now adds your connector, the shared list could end the token you were relying on.

Split the list. The sign-in request that your connector's authorization server sends to `auth.claude.com` during connector sign-up should omit `offline_access`. When your product needs a refresh token, request it at the time the person signs in from the product itself. Signing in with Claude is a beta service, so this behavior can change.